**`BetaClaudeTagBundleTarget`**

`BetaClaudeTagBundleTarget` is the return type of Get Bundle Target, a beta Claude Tag endpoint of the Claude API. It is a union of two types and describes one Bundle attached to one Slack channel or one Slack workspace. More types of target can be added.

```
BetaClaudeTagBundleTarget =
  BetaClaudeTagSlackChannelBundleTarget or BetaClaudeTagSlackWorkspaceBundleTarget
```